Mei-Lin teaches Rust and runs a server that helps students review sample programs with an AI assistant. She wants a tool call to deliver a file's contents directly, still labelled with where it came from and what kind of file it is.

In the Model Context Protocol (MCP) specification 2026-07-28, a tool result MAY embed a resource, identified by a suitable URI scheme, to supply additional context or data. The item has `"type": "resource"` and nests the URI, MIME type and contents under `resource`:

```json
{
  "type": "resource",
  "resource": {
    "uri": "file:///project/src/main.rs",
    "mimeType": "text/x-rust",
    "text": "fn main() {\n    println!(\"Hello world!\");\n}"
  }
}
```

This item goes in the result's `content` field. Servers that use embedded resources SHOULD implement the `resources` capability, so Mei-Lin should add that capability to her server as well.